**Q: I'm building an MCP server with webhook events. To help users debug, can I put the endpoint's error response text into `lastError`?**

No. The MCP Events extension (SEP-3415, 2026-10-05) says that `deliveryStatus.lastError`, returned when `events/subscribe` refreshes a subscription, MUST be a server-generated category when it is set:

- `connection_refused`
- `timeout`
- `tls_error`
- `http_4xx`
- `http_5xx`
- `challenge_failed`

It MUST NOT include the endpoint's raw response bodies, headers or status lines. Otherwise it could act as a response oracle, showing an attacker what a URL of their choosing returned. The category still helps a client diagnose connectivity or authentication problems with its endpoint. The same categories appear as `data.reason` on a `CallbackEndpointError` returned synchronously from `events/subscribe`.